After each product webinar, a marketing technologist wants automation to build a new library of replays in Zoom Events, add the recordings, swap out outdated clips and eventually remove old libraries. He needs to know which permission covers all of that editing.

In the classic OAuth scopes reference of the Zoom plugin for Claude (GitHub repository anthropics/knowledge-work-plugins), the matching permissions, called scopes, are `zoom_events_vod_channels:write` and `zoom_events_vod_channels:write:admin`. Both carry the description "View and manage on-demand video channels", where a VOD channel is an on-demand video channel. Each is associated with six APIs:

- Create VOD channel
- Update VOD channel
- Delete VOD Channel
- Add VOD channel videos
- Delete VOD channel video
- VOD channel actions

Creating, updating and deleting work on the channel itself, while the add and delete video calls manage its contents.